According to the comps-analysis skill in Anthropic's financial-services repository, "The best comp analyses evolve with each iteration." A comp analysis is a comparable company analysis, which benchmarks companies against their peers. The skill follows this claim with three pieces of advice: save templates, learn from feedback, and refine the structure based on what decision-makers actually use.